**Silent effects in configuration: a textbook passage**

An operator who turns on a protection expects it to hold. The Configuration Interaction Audit in the Claude Security plugin for Claude Code studies cases in which a second option defeats that expectation without any signal, and three of its patterns illustrate how.

The first works from above. In master-switch shadowing, a broad "off" option neuters a narrow "on" option while the operator believes the narrow one is still active. Documentation decides how the audit treats it. A master switch documented to have that reach makes the combination known. An undocumented reach is reported under class 2, which holds inconsistent combinations: those the program accepts without error, warning or documented description even though the code requires them excluded.

The other two work by going around the protection. In split enforcement, a check guards one entry path, and another option opens a second path that arrives at the same handlers without the check. Limit bypass has the same shape with a limit in place of a check. The primary path enforces the limit, and another option enables an alternate path on which the limit is absent.

The same concern shapes the audit's remedies. A program could respond to an inconsistent configuration by adjusting it quietly, but the audit tells Claude to prefer rejection over silent correction. Its stated reason is that a configuration corrected in silence is itself a surprise to the operator.